Priya builds an inventory lookup tool for a warehouse assistant. She tests it by pasting questions into a script and noting in a spreadsheet whether each answer looked right, which tells her nothing about why a run went badly.

The Claude Cookbook notebook "Tool evaluation" (published September 10, 2025, written in Python with the Anthropic SDK) replaces that spreadsheet with an evaluation report. Agents independently run tasks from an evaluation file, and each task gets an entry with these fields:

- **Prompt**: the task as asked
- **Ground Truth Response**: the expected answer
- **Actual Response**: what the agent answered
- **Correct**: ✅ or ❌
- **Duration**: in seconds, such as 20.41s
- **Tool Calls**: how the agent used the tools
- **Summary** and **Feedback**: the agent's account of its steps and its critique of the tools

Priya can compare expected and actual answers, then read the same entry for the explanation.